**Decision guide: which `/claude-api` subcommand fits the job?**

The `claude-api` skill, an Agent Skill for building on the Claude API, is invoked manually by typing `/claude-api` wherever the skill is installed. A subcommand after the command selects a specific workflow. Match your goal to the table.

| Goal | Command | Availability condition |
| --- | --- | --- |
| Move to a newer Claude model | `/claude-api migrate` | |
| Repair history edits that invalidate `thinking` blocks | `/claude-api preserved-thinking-migration` | |
| Create user profiles and attribute requests | `/claude-api user-profiles` | Skill bundled with the latest version of Claude Code |
| Check end customers' zero data retention (ZDR) eligibility | `/claude-api customer-zdr-eligibility` | Latest Claude Code, with the exclusions below |
| Set up a new Managed Agent (beta) | `/claude-api managed-agents-onboard` | |
| Review a Managed Agent's (beta) security settings | `/claude-api managed-agents-secure` | Skill bundled with Claude Code |

Choose `migrate` for a stepwise path to the newer model, with breaking changes and behavior shifts included. Choose `preserved-thinking-migration` when the concern is edits to conversation history, since it finds, measures and fixes those that invalidate `thinking` blocks.

Two subcommands concern the end customers who use Claude through your product. `user-profiles` modifies your code to create profiles and attribute requests for them. `customer-zdr-eligibility` writes code that checks which of them are eligible for ZDR. The ZDR subcommand cannot be used when Claude Code runs through a cloud platform or a Claude apps gateway, or when telemetry is off.

For Claude Managed Agents, `managed-agents-onboard` sets up a new agent through an interview. `managed-agents-secure` compares an agent's settings with the "Secure your Managed Agents deployment" guide and is read-only.